Subagent dispatch comes more readily to Claude Fable 5 than to prior models: it hands subtasks to other agents, called subagents, that run in parallel. Three practices go with this behavior. Use subagents frequently, tell the model explicitly when delegation is appropriate, and favor asynchronous communication between the orchestrator (the delegating agent) and its subagents over blocking until each one returns.